# FAQ: importing again into Claude Desktop on 3P

These answers cover Claude Desktop on third-party (3P), which can import a copy of claude.ai chats and projects. A duplicate is an imported project with the same name as an existing one.

**Claude can't read my imported project's folder in Chat. Is that expected?**
Yes. The import puts a folder on the project, and Chat has no access to it until you add the folder to the project again. Each imported project needs this once. An administrator can separately limit which folders Claude reads.

**Will a second import make the folder readable?**
No. Importing the project again leaves the folder unreadable.

**What if I clear the project out first?**
You can delete the project, or remove the import under **Import history** in **Settings > Import & export**. When you import from claude.ai again, the new project uses the same folder, and you must add that folder to the new project.

**I closed the wizard before handling a duplicate. Do I need to rerun the import?**
No. Open the **Projects** page. **Merge into existing** and **Keep separate** appear in a row under the duplicate's card and at the top of the duplicate's own page. Use them also when the wizard never showed its **Duplicates** step.

**After I merge, where do later imports go?**
Later imports from the same source go into the existing project. They don't bring files for the duplicate.

**Why was I asked about a merged project again?**
Claude Desktop asks again when the import is from a folder you added. It also asks again for a Claude Desktop export, unless you click **Import as my own** each time.